**Q: I was hoping to give design-space-explore a rough description of a bracket and have it model the part from nothing. That's what it's for, right?**

No. In the Claude for Manufacturing plugin, `design-space-explore` never designs from scratch. It works on variants of a CAD model that already exists: it reads the model's parameters, applies parameter sets, reads properties and creates variant documents.

Building a model from nothing belongs to a different skill. Step 7 of `rfq-to-quote`, the design step, builds an estimating model in a new document with create-from-scratch calls, working from a drawing (path C2) or from text specs (path A). Path A, the one that reads dimensions from text, has not been run. For `design-space-explore`, a base model has to exist first and be open in the Fusion desktop app.